Aisha started a Claude Code session in the cloud this morning to work through dependency upgrades. Now, from her laptop, she wants to pass it a note. She types `@` and the start of its name, but the suggestion list shows only the sessions running on the laptop.

That is how the typeahead for cross-session messaging behaves. Mentioning a session with `@`, available in Claude Code v2.1.232 or later, names the target of a message, and the typeahead offers her other live sessions on this machine. A cloud session or a Remote Control session shows up there only after Claude has listed or messaged her sessions beyond this machine. Aisha should first ask Claude to list those sessions. After that, she can type `@` again and pick the cloud session.